Chart 2, the research preview Helm chart for MCP tunnels in Claude Enterprise, has a proxy image, `mcp-proxy`, and no tunnel client image. The current release differs: it has two images, `tunnel-gateway` (the proxy) and `tunnel-client`. A tunnel on chart 2 can't gain `tunnel-client` through an in-place upgrade. When its page in **Organization settings > Tunnels** reads "This is a beta tunnel", the route to the two-image release is a new tunnel set up alongside the old one, while the old install keeps its chart unchanged.